**Annotated listing: the opening lines of a C# program that submits a Claude message batch**

The Message Batches API takes a list of message requests as one batch, and the results are read after processing has ended. The listing below sets up the Anthropic C# SDK and submits a batch containing one request.

```csharp
using System;
using System.Linq;
using System.Threading.Tasks;
using Anthropic;
using Anthropic.Models.Messages;
using Anthropic.Models.Messages.Batches;

AnthropicClient client = new();

var batch = await client.Messages.Batches.Create(new BatchCreateParams
{
    Requests =
    [
        new()
        {
            CustomID = "req-1",
            Params = new()
            {
                Model = "claude-opus-5-6",
                MaxTokens = 1024,
                Messages = [new UserMessageParam { Content = "Name three uses of a brick." }],
            },
        },
    ],
});
```

**The imports.** Three SDK namespaces come in: `Anthropic`, `Anthropic.Models.Messages` and `Anthropic.Models.Messages.Batches`. `System`, `System.Linq` and `System.Threading.Tasks` sit beside them. The client is then built with `AnthropicClient client = new();`.

**The call.** `Create` is awaited and accepts one `BatchCreateParams` object. It returns a batch object, and later code relies on two of its properties: `ProcessingStatus` for polling, and `ID` for polling and for fetching results.

**The square brackets.** `Requests` and `Messages` are both written as C# collection expressions. Entries in `Requests` use target-typed `new() { ... }`, so no type name appears there, while the user turn names its type, `UserMessageParam`.

**The two halves of a request.** `CustomID` is a string label, here `"req-1"`. `Params` holds the message parameters: `Model`, `MaxTokens` and `Messages`.

**What follows.** `Create` is the first of three methods on `client.Messages.Batches` used in order. `Retrieve` comes second and checks the status until processing has ended. `ResultsStreaming` comes last and reads the result of each request.